**`io.modelcontextprotocol/clientCapabilities` in MCP**

`"io.modelcontextprotocol/clientCapabilities"` is a required `_meta` key on requests in the Model Context Protocol (MCP) 2026-07-28. It holds a `ClientCapabilities` object that describes the client's capabilities for that specific request. Capabilities are declared per request rather than once at initialization, and servers MUST NOT infer them from prior requests. An empty object, as shown here, means the client supports no optional capabilities:

```json
{
  "_meta": {
    "io.modelcontextprotocol/protocolVersion": "2026-07-28",
    "io.modelcontextprotocol/clientCapabilities": {}
  }
}
```